On launch morning at a law firm, every paralegal who opens the Claude Office add-in gets an approval pop-up, and the operations manager asks IT what was missed. The firm had registered its own Entra app and added permissions, but nobody took the last step.

The claude-for-msft-365-install plugin says that registration ends the same way in every use case, whether Outlook (Graph), gateway or bootstrap authentication, keyless Foundry or Bedrock federation: go to *API permissions* and click **Grant admin consent for** the tenant. Without it, every user sees a consent prompt. In a tenant where user consent is disabled, users are blocked.

The related error is `AADSTS65001` (consent required). It appears when admin consent wasn't granted, or when a permission was added after consent was granted, in which case IT grants consent again.